`client.Beta.Messages.NewToolRunnerStreaming` in Claude's Go SDK accepts two arguments. The first is a `[]anthropic.BetaTool` slice listing your tools. The second is an `anthropic.BetaToolRunnerParams` value that wraps `BetaMessageNewParams`, where `Model`, `MaxTokens` and `Messages` are set. The non-streaming `NewToolRunner` takes arguments of this same shape. Both build the tool runner, a beta helper that runs tools such as `calculateSum` (defined earlier) when Claude calls them.

```go
runner := client.Beta.Messages.NewToolRunnerStreaming(
	[]anthropic.BetaTool{calculateSum},
	anthropic.BetaToolRunnerParams{
		BetaMessageNewParams: anthropic.BetaMessageNewParams{
			Model:     anthropic.ModelClaudeOpus5_6,
			MaxTokens: 1024,
			Messages: []anthropic.BetaMessageParam{
				anthropic.NewBetaUserMessage(anthropic.NewBetaTextBlock("What is 15 + 27?")),
			},
		},
	},
)
```